**My understanding is that in auto mode Claude can now see my deny rules ahead of time. Is that correct?**

That's correct, starting with Claude Code 2.1.353. Auto mode now shows Claude the block rules from your settings, namely `permissions.deny`, `autoMode.soft_deny` and `autoMode.hard_deny`. This happens on every provider, and the purpose is for Claude to run into those rules less often.

The release also reworked the prompt that follows a blocked command. When auto mode blocks a command, the prompt shows Claude's description of that command, and it comes up only when auto mode gives a reason for the block. A block without a stated reason doesn't bring up this prompt.